Two colleagues at a logistics firm each have a Zoom job to do. Hana wants a bot that can also look up channels. Omar, in IT, wants to automate administrative work involving users and meetings. Both suspect a single client won't be enough.

The rivet-sdk skill in the partner-built Zoom plugin (anthropics/knowledge-work-plugins) treats module selection as the first step in building with Zoom Rivet, where each module client bundles auth, webhooks and REST wrappers. It gives two examples of combining modules. For a bot plus channel lookup, it pairs `ChatbotClient` with `TeamChatClient`, which fits Hana. For admin automation, it pairs `UsersS2SAuthClient` with `MeetingsS2SAuthClient`, which fits Omar.

Because both apps would run two modules, the skill's advice for multi-module apps applies to them: assign each module a unique port.